Plotting p99 latency or error rate per minute for each paged service, with the deploys marked, is the kind of chart that the SRE agent may put in its postmortem in the "Ship Your First Managed Agent" workshop. Those two metrics are examples. The firm requirements are a minimum of one chart, real data computed by the agent's script from `/mnt/session/uploads/app.log`, and deploy markers, all set by the postmortem-report skill.